A job that finds one of your organization's plugins and adds it for Claude in Slack touches three permissions in turn. Finding the plugin's ID calls for `read:plugins`. Fetching the current list on the Claude Tag Bundle, which is what loads plugins into Claude's sessions, calls for `read:claude_tag`. Submitting the edited list calls for `write:claude_tag`. All three are scopes on the Enterprise Admin API key that the job uses with the Claude Tag API, a beta that is exclusive to Claude Enterprise organizations.